# How to handle errors from the Security posture results endpoint

This Compliance API call reads one organization's security control results:

```bash
curl --fail-with-body -sS \
  "https://api.anthropic.com/v1/compliance/organizations/91012d09-e48b-438e-a489-1bebfd8fa6f9/security_posture" \
  -H "x-api-key: $ANTHROPIC_COMPLIANCE_ACCESS_KEY" \
  -H "anthropic-version: 2026-10-21"
```

Failures arrive in the standard Compliance API error body. Handle them in four steps.

1. **Fix request and key problems.** A 400 `invalid_request_error` has three causes: a missing or invalid `anthropic-version`, any query parameter, or a parent organization without the Compliance API enabled. Correct whatever `error.message` names. A 401 `authentication_error` means the key is missing, unrecognized, or not a Compliance Access Key or Admin API key. A 403 `permission_error` usually means the key lacks both `read:compliance_org_data` and `read:org_audit`; either scope is enough.

2. **Wait for `retry-after` on a 429.** Two limits can produce `rate_limit_error`: the limit shared across the Compliance API, and a lower one specific to this endpoint. `error.message` identifies the one you used up.

3. **Inspect a 503 before choosing a retry policy.** If it is an `overloaded_error` whose `error.details.error_code` is `posture_evaluation_failed`, the result could not be produced. Wait for `retry-after` and try again. Should the same organization hit it on later runs, contact Anthropic support once. A 503 without an `error_code` is a temporary failure, as is a 504 `timeout_error`, and both call for exponential backoff.

4. **Record a 404 as no result.** Do not retry `not_found_error` immediately, and do not report the organization as free of failed controls. The body will not reveal the cause, since all 404s from this endpoint look identical, and a nonexistent path returns that same body.